**Q: Which release of the Anthropic TypeScript SDK introduced `tool_choice`? I also need to return images from a tool and stream tool calls.**

All three landed together in version 0.21.0 of the Anthropic TypeScript SDK (`anthropic-sdk-typescript`), released on 2024-05-16. It added:

- the `tool_choice` parameter;
- image block params inside `tool_result.content`, so the content of a tool result could hold images;
- streaming for `tool_use` blocks.

For context, 0.21.0 sat between the tool use beta in 0.20.0 (2024-04-04) and general availability of tool use in 0.22.0 (2024-05-30). If your project is pinned to 0.20.0, it predates `tool_choice`, images in tool results and `tool_use` streaming.